Microsoft Foundry deployments decide how fast a Claude request runs, taking the role that the `speed` request parameter plays in the Messages API elsewhere. A `claude-opus-5-6` deployment serves Claude Opus 5.6 at standard speed. Developers coming from Claude Opus 5.5 who want to stay on fast mode should hold on to their existing `claude-opus-5-5-fast` deployment.